An auction house describes estate lots by the hundred, and the plan was for an inexpensive lot-describer agent with few tools to do the bulk. The developer blocked the lead agent from inventing its own helpers in one place and assumed that covered large batch runs too.

Claude Managed Agents (beta) needs the setting twice. Inline agents, the ones a coordinator defines itself, run on the coordinator's model with all its tools. To stay on cheaper workers or narrow tool sets while dynamic workflows (runs for work with many pieces) are on, disable inline agents under `subagents` and again under `workflows`, and list the workers in `workflows.predefined_agents`. In Python:

```python
multiagent={
    "type": "multiagent_20261001",
    "subagents": {"type": "enabled", "predefined_agents": [describer.id],
                  "inline_agents": {"type": "disabled"}},
    "workflows": {"type": "enabled", "predefined_agents": [describer.id],
                  "inline_agents": {"type": "disabled"}},
}
```

This type is unavailable on Amazon Bedrock, whose older `coordinator` type cannot start workflow runs.